Adspirer Social Ads, a paid social agent in the Claude marketplace, plans, launches and autonomously runs social advertising campaigns on Meta Ads and TikTok Ads. It has full campaign read and write access. Every new campaign it launches begins in a paused state. The listing puts the division of roles this way: "You set the strategy and approve the moves — new campaigns start paused, so nothing goes live without you."